**Need an allowlist of model IDs for turning on Resumable Messages. Got one?**

Fourteen models support the Resumable Messages beta (header `resumption-2026-10-08`) on Claude Platform. Grouped by family:

- **Fable:** `claude-fable-5-2`, `claude-fable-5-1`, `claude-fable-5`
- **Mythos:** `claude-mythos-5-2`, `claude-mythos-5-1`, `claude-mythos-5`
- **Opus:** `claude-opus-5-6`, `claude-opus-5-5`, `claude-opus-5`, `claude-opus-4-8`
- **Sonnet:** `claude-sonnet-5-6`, `claude-sonnet-5-5`, `claude-sonnet-5`
- **Haiku:** `claude-haiku-5-5`

The only Haiku model on the list is `claude-haiku-5-5`, and `claude-opus-4-8` is the only entry from before the 5 series. Fable, Mythos and Sonnet each contribute three IDs, and Opus contributes four. Enable the feature only when the request's model is one of these.